Two requests land on an office manager's desk at an architecture firm on the same afternoon. A designer asks whether she may work from home for a month, and a partner wants to see how many people left last year. Anthropic's HR Plugin, designed primarily for Cowork and also usable in Claude Code, has a separate slash command for each.

For the designer's question, `/policy-lookup` finds and explains company policies such as PTO, benefits, expense, travel and remote work. The office manager can paste in handbook content, or the command can draw on a connected knowledge base.

For the partner's request, `/people-report` generates headcount, attrition, diversity or org health reports, and departures fall under attrition. Here the manager can upload data, or connect an HRIS for live data.